When an author wants a thought-leadership post on a personal LinkedIn profile, led by evidence and built on real experiences or clearly attributed opinion, the Claude marketplace plugin LinkedIn Posts Skills - Automations.app has a skill for that draft. Its identifier is `linkedin-founder-point-of-view`.